Mei, who manages a bakery, has stepped in to fill out a supplier's checkout page herself in the middle of her AI agent's task. A delivery arrives, and she is tempted to leave the half-typed card number on the screen.

She is using Claude Duet, Anthropic's agent, whose cloud browser a user can take over and hand back. The browser is designed to hide sensitive fields for passwords and card numbers from Claude. Websites are built differently, though, and it may not recognize every such field. After the handback, Claude can see what is left in a form.

Anthropic gives two tips. Click "submit" or clear sensitive details before handing back control or stepping away. When Claude Duet's sign-in form appears, use it: it is the best way to enter a password because it is designed to keep credentials concealed.